Planning a podcast research assistant, a developer asks what the conversation should look like once hours of discussion have been condensed. A recap would be enough while brainstorming episode themes. During script polishing, though, hosts refer to the exact wording of the line Claude just suggested.

Threshold compaction on the Messages API (beta, header `compact-2026-01-12`) summarizes older context into a `compaction` block when input tokens reach a set trigger, and it allows two ways to go on.

The first is to continue from the summary alone: include the `compact_20260112` edit and append each `response.content` to the history. That suits brainstorming.

The second keeps recent turns word for word. The app sets `"pause_after_compaction": True` in the edit, then reinserts those turns after the `compaction` block. That suits script polishing, at the cost of rebuilding the message list in application code.